**Q: A Zoom chatbot has no user logging in, so Server-to-Server OAuth is the natural pick, right?**

That is one of the pitfalls the Zoom plugin's team-chat skill warns about. The skill, part of the partner-built Zoom plugin in Anthropic's knowledge-work-plugins repository, states that Server-to-Server OAuth is not a fit for Zoom Team Chat chatbot features. For messages and actions that appear as a bot, it points to the Chatbot API with client credentials. That path typically sends messages through `POST /v2/im/chat/messages` and uses `imchat:bot`, which is added by enabling the Chatbot feature on the app. The token request goes to `https://zoom.us/oauth/token`, the URL Zoom uses for the token step in all grant types.